**Where an Agent SDK hook puts its control over an operation**

Anyone who has written Claude Code shell command hooks can reuse that JSON output format in the Claude Agent SDK, since callback hooks return the same structure in Python and TypeScript. To affect the operation in progress, such as denying a tool call or replacing a tool's output, the callback nests its settings in one dedicated object of its return value. Which settings are valid there changes with the event: `updatedInput` belongs to `PreToolUse`, while `updatedToolOutput` belongs to `PostToolUse`. The nested object is called `hookSpecificOutput`.